**Repository skills, agents, and commands in project cloud threads**

Skills, agents, and commands under `.claude/` load from every project repository into a cloud thread of a Claude Code project (public beta on Pro, Max, Ultra, Team, and Enterprise plans). Some threads skip them. One case is a thread that started before October 1, 2026. Another is a thread that started before December 8, 2026 where a repository name other than `.github` or `.permissions` starts with a dot. For either case, ask Claude to start a new thread. Threads in a self-hosted environment also skip them.